Text embeddings, the lists of numbers that represent the meaning of a text, are opaque: it isn't known what each number stands for. They remain useful because they capture semantic meaning in a way that allows mathematical comparison between different pieces of text. A RAG (retrieval-augmented generation) system built with Claude uses this property to find the document chunks most relevant to a question, comparing embeddings mathematically to determine similarity.